**Connection lost between approval and result (Claude Managed Agents)**

A client approves a custom tool call, then drops its connection before returning any output. When it reconnects to the paused Claude Managed Agents session, the call looks as though nobody had decided yet, because it still reads `ask` in `evaluated_permission`. The evidence of the earlier approval is in the session's events, as the client's own `user.tool_confirmation`. Once the client finds it, the only event left to send is `user.custom_tool_result`.